Every so often, agents stop reaching a florist's delivery-routing server until someone restarts the sign-in process. The restart works because the process loads public keys once, at startup, and never looks again.

Those agents run in Claude Managed Agents and sign in with workload authorization grants, short-lived JWTs that Anthropic signs and sends to the florist's token endpoint. The feature is in beta and available by request. Anthropic rotates the signing keys, so a key set loaded once goes stale.

Two refresh triggers replace the restart. The authorization server refreshes the key set regularly, and it also refreshes whenever a grant's header carries a `kid` (the key identifier) that it doesn't recognize. Keys come from the `jwks_uri` in the customer issuer's `/.well-known/openid-configuration`, and they are fetched only after the grant's `iss` matches a customer issuer that the server has stored.